To tell Claude Code that your plugin needs other plugins, some at any version and some within a tested semantic-version range, you write them all in one list in the plugin's manifest. A plain name leaves the version open, while an object with `name` and `version` constrains it. That list is the `dependencies` array of `.claude-plugin/plugin.json`:

```json
{
  "name": "deploy-kit",
  "version": "3.1.0",
  "dependencies": ["audit-logger", { "name": "secrets-vault", "version": "~2.1.0" }]
}
```